**Q: I'm building document mentions into my MCP client: when a user references a doc, its content should land in the prompt. I assumed that has to go through a tool. Is there another way?**

Resources are a strong fit for this. In the Model Context Protocol (MCP), a resource is read-only data that a server exposes at a URI, and its key advantage is that a client can proactively fetch that data without relying on tools or complex interactions.

For document mentions, your server can expose a templated resource such as `docs://documents/{doc_id}`. When a user references a document, the client reads the resource for that ID and automatically injects the returned content into the prompt.